**Why some members cannot be removed from a Claude Console Workspace**

Certain people in a Claude Console organization have permissions on every Workspace without being added by hand, and removing them from a Workspace is not possible. This applies to organization members with the Admin or Billing role. Automatic Workspace Admin status on each Workspace comes with being an Organization Admin. Automatic visibility into every Workspace's cost, usage, and limit values comes with the Organization Billing role, whose holders can be upgraded to Organization Admin.